**Q: What happens when I log in with Anthropic's `ant` CLI? I belong to two organizations and want to be sure I end up in the right one.**

You get to choose. Start the sign-in to Claude Platform with:

```bash
ant auth login
```

Your browser opens. On your first sign-in, you select an organization if you belong to more than one, as you do, and after that you select a workspace. Someone with a single organization goes straight to the workspace choice. Once you finish, both the CLI and the Anthropic SDK use those credentials automatically unless the `ANTHROPIC_API_KEY` environment variable is set.